**The AWS role is connected. Will Claude know what to do with it?**

*New to Claude Tag here. I finished connecting an IAM role in the admin settings. Is there anything else before people start asking Claude for reports from our bucket?*

Yes, Claude also has to be told what the role is for. Add a line to the custom instructions of the scope where the role's access bundle applies, describing the job and saying that access exists already. For example:

```text
Use the AWS CLI to read the S3 bucket example-reports in us-west-2. AWS access is already set up.
```

Swap in your own bucket and region. Confirm as well that the bundle applies to the channels in question, because a bundle created in the connect dialog applies nowhere until you choose places.